When a local filing agent in another country handles an entity's compliance, the status has to be checked with that agent directly. Such entities therefore appear in their own part of the compliance report, listed by country and filing type with the managing agent's name. If the tracker has no local agent recorded for an entity, the line says so and suggests adding one with `--update`. This part carries the heading AGENT-MANAGED in the entity-compliance skill of the corporate-legal plugin, from `anthropics/claude-for-legal`.